An insurance company's support bot looks up policy documents through a function that runs on the company's own servers. Claude asks for a lookup, the application runs it, and the text goes back to Claude. Agents reviewing the chats complain that they cannot tell which document an answer came from, so the developer has been begging Claude in the prompt to name its sources.

That lookup is a client-side tool: the developer's code runs it and returns a tool result. Since September 3, 2025, the Claude API has supported citable documents in client-side tool results. The developer can return each policy as a citable document within the tool result, so Claude can cite the material that the tool supplied. The Handle tool calls guide on Claude Platform covers how to do so.